**Ignoring Claude's requests to leave the sandbox**

While Bash sandboxing is on, Claude can ask to run a command unsandboxed. An administrator writing a Claude Code managed policy may want such requests disregarded, so that asking doesn't move a command out from under the operating system's limits on writes and network access. Claude Code disregards them when `allowUnsandboxedCommands`, a key in the `sandbox` object, has the value `false`.